`autoCompactWindow` is an optional numeric field of `AgentDefinition`, the subagent configuration type in the TypeScript Agent SDK. It lowers the auto-compact window for the agent when that agent runs as a subagent. The value is a token count of `100000` or more. The field requires TypeScript Agent SDK v0.3.296 or later.

```typescript
const agent: AgentDefinition = {
  description: "Use for long codebase searches",
  prompt: "You search the codebase.",
  autoCompactWindow: 100000
};
```